**Design note: an internal dashboard for Claude usage and spend**

*Goal.* The platform team wants one view of how the organization uses Claude, what it costs, and how close API traffic runs to rate limits.

*Organization-wide usage and cost.* The Usage and Cost API, released on August 18, 2025, is the data source for this panel. It lets administrators monitor their organization's usage and cost data programmatically.

*Organization details.* The dashboard header draws on the Admin API, which gained an endpoint for retrieving organization information on that same day, August 18, 2025.

*Claude Code adoption.* Engineering managers asked how Claude Code is being used. The Claude Code Analytics API, launched September 10, 2025, answers that with productivity metrics, tool usage statistics, and cost data. Its metrics are aggregated by day, so this panel shows daily figures and we do not present it as a live feed.

*Rate limit headroom.* We link out for this one. Since September 5, 2025, the Usage page in the Console has offered rate limit charts that track both API rate limit usage and caching rates over time.

*Decision.* Build three panels on the programmatic interfaces: usage and cost, organization information, and Claude Code metrics. Keep the Claude Code panel labeled separately, because it describes Claude Code specifically, while the Usage and Cost API reports on the organization's usage and cost. Point on-call engineers to the Console charts for rate limit questions.